**Q: If I clear space in the Storage window and regret it, can I get things back? And will it touch my pinned stuff?**

You can't get them back. Deletions made in the **Storage** window of Claude Desktop on third-party (3P) can't be undone.

Pinned sessions are the exception to what the window frees up. The window lets you free up disk space that your own sessions use on the device, except for sessions that you have pinned. For the rest, it deletes inactive chats and tasks, and it removes the Git worktrees of Code sessions that you select. You open it from **Settings > Desktop app** by clicking **Manage** next to **Storage**, in Claude Desktop 3.6556.1 or later.